**Q: BigLaw Bench: what is it, and how are answers scored?**

BigLaw Bench is the proprietary benchmark of Harvey, a legal AI company. It measures an AI's ability to complete real-world legal tasks, and Harvey tests every model on it. Grading covers two dimensions. The first is substance, which includes accuracy, materiality and hallucination rates. The second is form, such as tone, length and formatting. A model's output is therefore judged both on what it says and on how it is presented. In Anthropic's case study on Harvey, Niko Grupen, Harvey's Head of Applied AI, said that "Evaluation of models for domain-specific tasks is one of our core strengths at Harvey."